The ClickUp connector for Claude, a link between AI agents like Claude and a ClickUp workspace, offers five time-tracking tools. Tracking is started with `clickup_start_time_tracking` and stopped with `clickup_stop_time_tracking`. The tool `clickup_add_time_entry` adds a time entry, `clickup_get_current_time_entry` gets the current one, and `clickup_get_task_time_entries` gets the time entries for a task.